`context_management` is the Claude API request parameter that configures context editing, a beta feature for clearing selected content from a growing conversation. Its `edits` array lists the edits to apply. In the Python SDK, the parameter goes to `client.beta.messages.create(...)` together with `betas=["context-management-2025-06-27"]`. The feature is available on all supported Claude models, including `claude-opus-5-6`:

```python
response = client.beta.messages.create(
    model="claude-opus-5-6",
    max_tokens=16000,
    messages=[{"role": "user", "content": "Hello"}],
    betas=["context-management-2025-06-27"],
    context_management={
        "edits": [
            {
                "type": "clear_thinking_20251015",
                "keep": {"type": "thinking_turns", "value": 2},
            }
        ]
    },
)
```